A board-game rules helper follows a publisher's "Errata" link, which appears in a background page nobody asked for. The original page is still in front, and the developer wonders whether the newcomer must be declared the current one.

It doesn't have to be. With the browser use tool (`browser_toolset_20260801`), answer the click with its acknowledgment plus a `browser_state` block that lists both tabs and names the opened one in `state_changes`. Mark `"active": true` on whichever tab your executor left active, here still `tab-1`:

```json
{
  "type": "tool_result",
  "tool_use_id": "toolu_01EgTXj1FjE2FCTt2zNFWLao",
  "toolset_name": "browser",
  "content": [
    { "type": "text", "text": "Clicked element ref_5." },
    {
      "type": "browser_state",
      "tabs": [
        { "tab_id": "tab-1", "title": "Rules", "url": "https://example.com/rules", "active": true },
        { "tab_id": "tab-2", "title": "Errata", "url": "https://example.com/errata" }
      ],
      "state_changes": [{ "type": "tab_opened", "tab_id": "tab-2" }]
    }
  ]
}
```

Claude then receives the text and a Tab Context footer, with no `list_tabs` call needed to discover the tab.